**Q: Where do conversations actually end up with Claude Desktop on Claude for Government? Does the service keep what we type?**

Conversation content remains on the user's device. The one exception is under your control: if an administrator selects categories in **Telemetry content capture** on the Config page, Claude Desktop also sends that prompt, response, and tool content to your agency's own OpenTelemetry collector, never to Anthropic. To reach the model, each request is proxied by the Claude for Government service to a model endpoint within the FedRAMP High boundary. Along the way the service records per-request metadata only and does not record the content.